A desktop support technician set telemetry options directly on a few staff laptops, hoping to point them at a test collector. After the members signed in, the apps stopped using those options. This is expected in Claude for Government: once a member has signed in and the app has loaded their configuration from Claude for Government, the app takes its telemetry settings from that configuration alone and ignores any set on the device itself. The place to change the destination is the **Telemetry endpoint** setting on the admin portal's **Config** page.

He also should not wait for help desk tickets to learn that the collector is down. Claude Desktop keeps working when the collector refuses requests or cannot be reached, and members see no error. Silence from members says nothing about whether telemetry is arriving.